Testing is the stated purpose of the robots.txt override in one Airbnb search tool for Claude. Unless that option is used, the tool keeps its default behavior, which is to respect robots.txt. Both the default and the testing override are described on the claude.com marketplace page for Airbnb Search & Listings, a Desktop Extension that searches Airbnb listings and returns property information.